**How do I tell that a Helm MCP tunnel reconnected after a token swap?**

*Claude Enterprise MCP tunnel, installed with Helm. New connect token applied after a leak. What signal says it worked?*

Look at pod readiness. On a Helm install of a Claude Enterprise MCP tunnel, a pod that is Ready is connected to Anthropic. Once you apply the connect token change, wait for two conditions: no old pod is left, and each new pod is Ready. Both conditions apply whether you switched to a new Kubernetes Secret or a secrets tool wrote the new token into the existing Secret and you changed `tunnel.tokenVersion`. A single new Ready pod running beside old ones doesn't meet them yet.